A Spanish teacher is tempted to let students rehearse conversations with AI, yet he can't tell whether that would help them or crowd out practice with classmates. His habit in such moments is to go ahead and hope. The Claude Academy course AI Fluency for K-12 Educators asks educators to decide in advance what they will do when unsure whether an AI use is ethical, and it gives four examples: pause, consult a colleague, review district guidance, or pilot cautiously. These are examples, and each educator writes the commitment in their own words, finishing the sentence "When I'm unsure whether an AI use is ethical, I will:". This teacher might commit to talking with a colleague first and then piloting the activity cautiously.